A new organization is the right place for Enterprise Frontier Safeguards (EFS, beta) when your company has Legacy Zero Data Retention (ZDR) together with a Business Associate Agreement (BAA) with Anthropic. In that case, don't declare the current organization free of protected health information (PHI), whether the Verification Portal or your account team is the channel. Other companies on Claude Models on Google Cloud (Anthropic managed) answer the portal's PHI prompts, or ask the Anthropic account team when no prompt appears. Either path produces the no-PHI record that EFS access depends on.